Sam owns a bike repair shop and has just finished installing a new assistant app. He stares at the empty thread, unsure what to ask.

Claude Duet, a proactive agent in research preview, has three good starting points. The first is one small task already on today's list, such as "Clear out anything in my inbox that I don't need to read," which shows Sam how it works in his apps before he gives it more. The second is his whole to-do list in a single message, typed or spoken, in any order; Claude Duet can answer the quick questions right away and turn the rest into tasks. The third is asking "What could you take on for me this week?" Claude Duet then suggests tasks from his own email and calendar, and Sam chooses which to keep.